**Q: I have a long list of files to move to a new logger API. What's a sensible way to batch that with Claude Code?**

Loop over the list in bash and start one `claude -p` run, which runs once and exits, per file:

```bash
for file in $(cat files.txt); do
  claude --bare -p "Migrate $file to the new logger API and commit. Reply OK or FAIL." \
    --allowedTools "Read,Edit,Bash(git add *),Bash(git commit *)" \
    --permission-mode dontAsk \
    --max-turns 20
done
```

A run that finishes replies `OK` or `FAIL`, while one that hits the 20-turn limit exits with an error instead. Try three files first, see what goes wrong, fix the prompt, then run the rest. Because `--bare` doesn't use your claude.ai login, set `ANTHROPIC_API_KEY`, pass an `apiKeyHelper` in the `--settings` file, or use your cloud provider's credentials.